A department head prints teacher plans for his team and finds that long paragraphs go unread, side comments get buried, and the academic standard is often pasted in several places. He asks what limits apply to plans made as Word files.

The `k12-lesson-differentiation` skill (anthropics/k12-teacher-skills) has a Word path, on which a renderer builds the documents block by block from `differentiation.json`. On that path a `paragraph` or `labeled` block is at most 3 sentences. An aside longer than one sentence becomes its own `callout` block, which has this shape:

```
{type: callout, kind: special|student-task|teacher-note|student-note, label, text}
```

The standard is quoted once, in the target-standard callout, and it is drawn from `shared`, the part of the file where content used across documents is registered. These rules belong to the Word path only.